A newsletter platform emails the editor as soon as an agent's issue has been reviewed. Editors keep receiving "ready" emails for drafts that the agent is still rewriting.

The code treats every finished review as the final one. In Claude Managed Agents (beta), an outcome has a separate grader score each iteration against a rubric, and a `span.outcome_evaluation_end` event marks the end of a single iteration's grading. Its `result` tells the two situations apart. A result of `needs_revision` means the agent starts another iteration, so work continues. A result of `satisfied` is terminal for that outcome, and the session goes `idle`.

The platform should send its "ready" email when `result` is `satisfied`. On `needs_revision` it should keep listening to the session event stream, since the agent begins the next iteration on its own.